An internal-integration token is the Sentry credential to create for the Claude Tag Sentry connector. You make it in Sentry under Settings → Developer Settings → Internal Integrations, and you scope it to the projects that Claude should read. Create this kind of token rather than a user auth token. Sentry's own guide to creating it is at docs.sentry.io/integrations/integration-platform/internal-integration/.